A 200-day range of organization activity summaries currently comes back whole in a single page, even though the default page size is 100 and even if a smaller size is requested. The page-size setting, valid from 1 to 1000, has no shortening effect on the series yet. That setting is the optional `limit` parameter of Get Activity Summaries (`GET /v1/organizations/analytics/summaries`), a beta Claude API endpoint for Claude Enterprise organizations with a `read:analytics` key.